The layout engine behind an interactive children's storybook stores tap targets on a 0 to 1000 grid. Its developer asked a Claude 4.7 model to answer on that grid directly when finding animals in each illustration, and the targets often miss.

Claude does poorly with normalized coordinates such as 0 to 1000, where positions are expressed relative to the image's size. The prompt sent to the Claude API should request absolute pixel coordinates, for example "Give each animal's bounding box in absolute pixel coordinates." The app then normalizes in Python:

```python
x_norm = x / resized_width * 1000
y_norm = y / resized_height * 1000
```

The resized width and height are those of the image Claude processed, before padding. For an illustration within 2576 px and 4784 visual tokens, the limits for Claude 4.7 and later, they equal the uploaded dimensions.